# Questions implementers ask about MCP webhook delivery

The answers describe the Events extension to the Model Context Protocol as accepted in SEP-3415 (created 2026-10-05, status Final). The current MCP specification governs any later changes.

**What situation are webhooks designed for?**
They suit remote MCP servers for which a long-lived push connection or frequent polling is impractical. The client supplies a callback URL, and the server sends each event there as a POST.

**Does a client call `events/subscribe` before polling or streaming?**
No. That method exists only for webhooks, where the server cannot deliver until it knows the destination. Poll (`events/poll`) and push (`events/stream`) work without it.

**Should a client SDK let developers type in their own signing secret?**
It should not encourage that. `delivery.secret` is the HMAC secret used to sign deliveries. SDKs should generate it for the application and should avoid exposing an interface that leads to hand-picked values.

**A server granted a subscription with no expiry and then restarted. May it forget the subscription?**
No. A server that grants long or no-expiry lifetimes must keep those subscriptions for as long as it promised, and a restart does not release it from that duty. A server unwilling to take this on can return a finite `refreshBefore`, the field that states the granted expiry, even when the client requested no expiry with `ttlMs: null`.